The engineer running a customer support chatbot expects each follow-up request to reuse the cached beginning of the one before it, yet the reuse is only partial. She wants the API to tell her why.

The Claude Messages API offers request-level diagnostics for this. `DiagnosticsParam` is the request-level diagnostics object that currently carries the previous response id for prompt-cache divergence reporting. The companion `Diagnostics` object explains why the prompt cache could not fully reuse the prefix of the request named by `diagnostics.previous_message_id`. In practice, she supplies the id of the earlier response through `diagnostics.previous_message_id`, which names the request to compare against, and reads the `Diagnostics` object for the reason that request's prefix was not fully reused.